Claude branding is optional for partners that integrate Claude Managed Agents (beta). A product may leave Claude unmentioned. Once it does reference Claude, Anthropic's naming rules take effect. The allowed forms are "Claude Agent", "Claude" inside a menu already labeled "Agents", and "{YourAgentName} Powered by Claude" for a partner with an existing agent name. The disallowed names are "Claude Code", "Claude Code Agent", "Claude Cowork" and "Claude Cowork Agent".